**Claude 4.7 and later: the high-resolution tier**

The high-resolution tier is the set of image limits that the Claude API applies to Claude 4.7 and later models. It allows a long edge of at most 2576 px and at most 4784 visual tokens per image, where an image costs `ceil(width / 28) * ceil(height / 28)` visual tokens. An image must satisfy both limits to avoid a resize. A 2560x1440 screenshot costs 92 × 52 = 4784 tokens, so it just fits and is processed at full size.